An edit record is the entry that a preserved-thinking audit of a Claude API integration keeps for each change the code makes to content it has already sent. Preserved thinking ties every `thinking` block's `signature` to the system prompt, tools and messages before it, so such changes invalidate later reasoning. The record has four parts: the cause in the API's words (the `pattern`), the site in the code, the traffic class, and a label of deliberate or accidental. Accidental edits get removed outright. Deliberate ones get an append-only replacement, or are measured and then decided on when no such form exists yet.